Follow-up prompts extend a volunteer management system after Claude has built it, by continuing the same conversation. Claude Academy suggests three. The first adds role descriptions for new positions in the same detailed format as the existing roles. The second creates a program evaluation system with quarterly volunteer satisfaction surveys, an annual impact assessment, a retention metrics tracker and an improvement planning template. The third designs recruitment materials: a one-page overview flyer, social media post templates, a volunteer interest form and talking points for recruitment presentations.